**Does setting `us-west-2` cancel global routing on Bedrock?**

*Terse:* Client has a region. Model ID says `global.`. Contradiction?

**Answer:** No. A Claude call to an Amazon Bedrock global endpoint can still name an AWS region for the client or URL. The `global.` prefix on the model ID is what selects global routing. In Python with Anthropic's SDK:

```python
from anthropic import AnthropicBedrock

client = AnthropicBedrock(aws_region="us-west-2")

message = client.messages.create(
    model="global.anthropic.claude-opus-4-6-v1",
    max_tokens=256,
    messages=[{"role": "user", "content": "Suggest a name for a bakery."}],
)
```

With cURL, the region appears in the host, `bedrock-runtime.us-west-2.amazonaws.com`, and the prefix still decides the routing.

For Claude Opus 4.6, install with `pip install -U "anthropic[bedrock]<2"`. The latest SDK defaults to API version `2026-10-21`, which models numbered 4.6 or lower don't support on Bedrock, and those requests can return a 400 error.